A common slip on the Claude API is to hear "opus 5" and send the newer `claude-opus-5-6`. A user who states that version wants Claude Opus 5, which is `claude-opus-5`. Other stated versions are honored just as literally: a request for 4.6 gets `claude-opus-4-6`, 4.7 gets `claude-opus-4-7`, 4.8 gets `claude-opus-4-8`, and 5.5 gets `claude-opus-5-5`.